`/status` in Claude Code confirms which credential source is active and the name of the Anthropic credential profile in use, which helps when diagnosing an `Anthropic profile login expired` error. If you decide to stop using that profile, unset the `ANTHROPIC_PROFILE` environment variable if you set it. Then authenticate another way, for example with `/login` or with `ANTHROPIC_API_KEY`.